**Our teams are split across Microsoft Foundry, Google Cloud and AWS. Who gets Claude's tool search?**

*I want one design that loads tools on demand for all three groups.*

All three groups can use it. The tool search tool, which has Claude find and load tool definitions as needed, is available through the Messages API on these platforms:

- Claude API
- Amazon Bedrock
- Claude Platform on AWS
- Microsoft Foundry
- Claude Models on Google Cloud (Anthropic managed)
- Claude Models on Google Cloud (Google managed)

One exception affects the AWS team. On Amazon Bedrock's `bedrock-runtime`, tool search works only through the InvokeModel API. The Converse API doesn't offer it, so any `bedrock-runtime` code built on Converse has to call InvokeModel instead to use tool search.